Query decomposition in the search-strategy skill of Anthropic's enterprise-search plugin has three steps. Step 1 identifies the query type, classifying the user's question so that a search strategy can be chosen. Step 2 extracts the search components, such as keywords, entities and constraints. Step 3 generates sub-queries, creating one or more targeted queries for each source that is available. A source here means a connected tool, for example chat, a wiki or a project tracker.